**Q: I found a file called troubleshooting.md in one of Anthropic's GitHub repos about monitoring Claude Code. What is it for?**

That file, in the repository anthropics/claude-code-monitoring-guide, is the Claude Code Troubleshooting Guide. It offers quick solutions for common Claude Code issues related to telemetry and ROI (return on investment) measurement. The problems fall into five groups: telemetry, installation, authentication, performance and metric collection. Most entries state a problem, such as metrics not appearing in Prometheus or Grafana, and then list fixes, often as shell commands. A closing "Getting Help" part covers what to do when none of the fixes work. The repository as a whole is a walkthrough for setting up telemetry, measuring costs, tracking productivity and calculating ROI for Claude Code usage.